The `/diff` view in Claude Code was changed in version 2.1.222 to use raw git blob content. The same improvement reached the Remote Control workspace diff and the file-edit diffs in Claude Code on the web sessions. All three now ignore diff drivers and textconv that are configured in the workspace.